**Q: My understanding is that when something breaks mid-review, the Prior Authorization Review Skill is supposed to tell the reviewer what happened and offer choices. Is that right?**

Yes. The Prior Authorization Review Skill in Anthropic's anthropics/healthcare repository lists four practices for Claude to follow, and two of them cover this case: provide clear, actionable error messages, and give users options when things go wrong. The other two are to validate data quality at each step and to execute MCP calls (lookups through the skill's data connectors) in parallel where possible.

One example comes from the skill's error handling. If confidence in clinical data extraction is below 60%, Claude is told to warn the user with the confidence score and the low-confidence areas, then offer to continue, request additional documentation, or abort.